**Once Orla is connected to Claude, which parts of my books can it see?**

Orla's listing for its Claude connector states the rule as "It reads what you can read." By Orla's account, that covers accounts and balances across every rail, transactions with their dates and payees, and your categories. It also covers budgets together with what has been spent against them, what the Orla space is worth right now, and shared expenses with who owes whom. The queue of payments that are waiting for a human signature is readable as well.